The `usage` object in a Claude Messages API response reports web searches beside the token counts. After one search with the web search tool, it can look like this:

```json
{
  "usage": {
    "input_tokens": 6039,
    "output_tokens": 931,
    "server_tool_use": {
      "web_search_requests": 1
    }
  }
}
```

The value `1` means one search. Web search usage is charged in addition to token usage, so the search count and the token counts each contribute to the cost.